# Connectors, live artifacts and MCP pages in Claude Desktop 3P deployments

Version 19.9903.0 of Claude Desktop (2026-12-10) extended what connectors and MCP servers could do in third-party (3P) deployments, and gave administrators controls alongside the additions.

The built-in Microsoft 365 connector gained SharePoint lists and HTML pages wherever its `scope` setting allowed them. By default, Claude asked before changing or publishing anything. One entry switched off both features: `sharepoint_get_lists` set to `blocked` in `toolPolicy`. OneNote, sharing links, and contact details in people search arrived in the same release, also subject to `scope`. New permissions were to go into `scope` only after every computer had this version.

For connector tools not marked read-only, `mcpWriteToolsAlwaysAllowEnabled` was new. Set to `false`, it took away the "Always allow" choice outside Code, and approvals that people had saved for those tools stopped applying there, except in scheduled tasks.

Three keys governed artifacts, each restricting something when set to `false`:

- `artifactsClaudeEnabled` stopped live artifacts from asking Claude.
- `artifactsConnectorsEnabled` stopped live artifacts from calling people's connectors.
- `artifactsDesignSystemsEnabled` (beta) prevented people from adding or picking a design system for Design and Slides.

Finally, Code sessions began supporting interactive pages from MCP servers. Such a page could load from the websites that it named, as long as `coworkEgressAllowedHosts` allowed those sites.